**I assumed `write-query` in the Data Analyst plugin was only for simple lookups. Is it any use for heavier SQL work?**

That assumption is mistaken. The description of the `write-query` skill, part of the Data Analyst plugin in Anthropic's anthropics/knowledge-work-plugins repository, names four situations it is meant for. The first is translating a natural-language data need into SQL. The second is building a query made of several CTEs (common table expressions, the named steps written in WITH clauses) with joins and aggregations. The third is optimizing a query against a large partitioned table. The fourth is getting dialect-specific syntax for Snowflake, BigQuery, Postgres and others. One of its examples involves a 500M row events table partitioned by date.